A data analyst at a sporting goods brand hears that prompts, answers and the model's reasoning from the internal merchandising assistant will land in a company bucket, and starts sketching a dashboard on top of them.

That dashboard can't be built on Sealed Safety Data. Under Enterprise Frontier Safeguards (EFS, in beta) on Claude Platform on AWS, Sealed Safety Data consists of prompts, responses and model reasoning encrypted in Anthropic's format. The workspace setting **Sealed Safety Data storage** controls where Anthropic sends it, but your team can't read it, even in your own bucket. Readable Transcripts and Safety Cases follow a different setting, **Safety Case and Transcript storage**.

The destination also isn't immediate. Until your bucket selection takes effect, Sealed Safety Data might go to Anthropic-managed storage, including from a new workspace and in organizations with a Legacy Zero Data Retention (ZDR) arrangement.